A second-grade teacher has always told struggling students to circle clue words in story problems. When he asks Claude for a supported version of his addition worksheet, he expects the same trick on the page and wonders whether it belongs there.

Rule R4 in the math reference of Anthropic's `k12-lesson-differentiation` skill rules it out. The rule says below-level scaffolds must support thinking without revealing answers, and it tells Claude never to use answer-revealing hints or keyword strategies. Its example of a keyword strategy is "Look for 'together' — that means combining." The reason it gives is that keyword strategies undermine standards that test against shortcuts.

In place of clue words, R4 accepts supports such as a visual organizer matched to the concept or the sentence support "I know ____ and ____. The part I don't know is ____."